**Controlling a person's `PermissionRequest` hook**

An organization concerned that a person's classic `PermissionRequest` hook in Claude Code might answer permission asks needs `allowManagedHooksOnly`, the control meant for such hooks. Holding an ask against a plugin's looser verdict does not close that route, because the ask continues to be answered by whatever answers asks on the person's behalf. This is one stated limit of the sec-default mod; another is that sessions without the mod seated are outside its hold altogether.